**Preventing duplicate rows in a recurring session export**

An export table keyed on user and start time can end up holding the same Claude Enterprise local session twice. The Compliance API reports the start as `created_at`, the time of the earliest retained call, and that value can differ from one run to the next. Re-fetched transcripts also repeat messages that were already stored. Both problems are solved by deduplicating on `id`, for sessions and for messages alike. Store session IDs without parsing them or validating their shape, as they are opaque and their format might change without notice.